A contract-review agent in Claude Managed Agents (beta) might need to read many contracts in parallel through a workflow run, or create its own subagents. A `coordinator` agent can do neither; it delegates to listed subagents and consults an advisor model. The API still accepts `coordinator`, but for this agent the type to choose is `multiagent_20261001`, which also covers listed subagents and an advisor. Amazon Bedrock offers neither that type nor advisor models.